Two administrators at a holding company pull the Claude configuration of the same subsidiary and get lists of different lengths. One sees domain and sign-in provider details; the other does not.

The difference can come from their API keys. In the response of the Compliance API endpoint `GET /v1/compliance/organizations/{organization_id}/settings`, five settings describe the whole parent organization: `verified_domains`, `identity_providers`, `organization_creation_blocked`, `connector_domain_guard_enabled` and `centralized_management_enabled`. They are returned only to API keys that are not restricted to a single organization. The administrator who is missing them needs to call with such a key.

Two of the five carry a further condition. `organization_creation_blocked` and `connector_domain_guard_enabled` are true only while the parent organization has a verified domain, so a false value should be read alongside `verified_domains`.